**Q: If our MCP fetch server goes down, does Claude Desktop fall back to fetching pages itself?**

It doesn't fall back. In Claude Desktop on third-party (3P), when `replacesBuiltinTools` in a `managedMcpServers` entry routes Web Fetch through your server, a fetch fails while the server isn't connected.

Web Fetch is off altogether in three other situations:

* More than one entry names `WebFetch` in `replacesBuiltinTools`.
* The value can't be read.
* A user has the server's connector switched off in their app, which turns Web Fetch off for that user.

In each of these cases, Web Fetch doesn't request the page directly. Older versions that ignore the key are a separate matter, and adding `"WebFetch"` to `disabledBuiltinTools` removes direct fetching there.